Products flagged `promo_next_month=1` or `is_seasonal=1` with less than 14 days of cover on hand get their own place in the StockPilot weekly inventory report. The flags are read from `/mnt/user/data/products.csv` and combined with the days-of-cover figure already computed for the report. Each such SKU receives a single line with its reason and a recommended action. Anthropic's weekly-report skill, in the anthropics/cwc-workshops repository, calls this section Forecast Risk.